When a token request arrives with no scope, the authorization server of a video render farm skips its permission check altogether. It also never looks at which MCP server the token is for, although only some studios have bought the premium GPU server.

The studios' agents use workload authorization grants from Claude Managed Agents (beta, by request), JWTs that Anthropic posts to the token endpoint together with a `resource` parameter and, possibly, a `scope` parameter. Two checks close the gaps.

First, the server confirms that `resource` identifies an MCP server this customer is allowed to use, so a studio on the basic plan is refused the premium one. Second, it confirms that the calling agent is allowed the scopes in `scope`. If `scope` is absent, the same test runs against the server's default scope.